A deputy general counsel is training a junior colleague and wants to show exactly which events should push an AI matter up the chain.

He opens the practice profile template from Anthropic's `ai-governance-legal` plugin, in the claude-for-legal repository, which the cold-start-interview skill fills in. Its escalation matrix has a "When" column with a trigger for each issue:

- New use case, standard tier: ambiguous risk tier.
- New use case, elevated tier: outside approved categories.
- New use case, high tier: a new consequential AI product, biometric use or automated adverse decision.
- Vendor AI incident: data exposure, or model failure affecting customers.
- Employee AI misuse: policy violation with legal exposure.
- Regulator inquiry: "Always".

The regulator row has no entry under "Handle at", and its "Escalate to" placeholder reads "GC + you immediately". The names in the matrix are placeholders for the company's own people.